**We've defined several custom roles in Claude Enterprise. Can I see what each of them permits on one particular connector?**

Yes, the Admin API's Connectors API has an endpoint for that view. `GET /v1/organizations/connectors/{connector_id}/rbac_roles` returns what each custom role allows on a single connector, which you identify by its `id`.

```bash
curl --fail-with-body -sS \
  "https://api.anthropic.com/v1/organizations/connectors/$CONNECTOR_ID/rbac_roles" \
  -H "x-api-key: $ANTHROPIC_COMPLIANCE_ACCESS_KEY" \
  -H "anthropic-version: 2026-10-21" \
  -H "anthropic-beta: ce-connectors-2026-09-16"
```

A Compliance Access Key with `read:compliance_org_data` can make this call while the Compliance API is on. The Connectors API is in beta for Claude Enterprise organizations and is unavailable where HIPAA readiness is enabled. The `anthropic-beta` header shown above is required, and the endpoint returns 404 Not Found without it.